**Sentiment that must be positive, neutral, or negative**

A review-analysis job wants each JSON result from Claude to carry one of three sentiment labels and nothing else. With structured outputs (`output_config.format` in the Messages API), the response follows a schema, and the schema can list the permitted labels. The keyword for that list is `enum`. One caveat applies if the job runs on Claude 5.5 or an earlier model: capitalization is the exception to the fixed-option limit there.